**I run one office's organization in Claude for Government. I assumed I'd add users and adjust our settings in the tenant admin portal. Is that the right place?**

It isn't. The tenant admin portal is meant for people who manage an agency's overall Claude for Government deployment across every organization. Since you manage a single organization, your tool is the organization admin portal, where each organization's own owners manage that organization's users, seats, and settings. The two portals divide the work by scope: tenant administrators look after the agency as a whole, and organization owners look after their own organization. For your office's users, seats, and settings, go to the organization admin portal.